Cloud administrator Beatriz keeps a register of her company's AWS resources. Among the details of the team's agents she finds an ARN, which is an AWS resource identifier, and files it under IAM roles. Then she notices that some agents have no value there at all.

The field is `resource_arn`, returned for each item by the List Agents endpoint of Claude Managed Agents on Amazon Bedrock (`GET /anthropic/v1/agents`, beta). It is the ARN of the agent itself, not of an IAM role, so it belongs in the agent's own register entry. The value never changes, which means Beatriz can record it once. It is at most 512 characters long, and that sets the column width.

The empty cases are expected: `resource_arn` is null for an agent that was created without one. Her register should allow null there and rely on the agent's `id` as the unique identifier.